**Q: Before I add it, I'd like the inventory. How many skills come with the Email Design & Copy - Automations.app plugin, and what are they called?**

There are seven skills in Email Design & Copy - Automations.app, a plugin in the Claude marketplace. Three of them design new emails: `design-email`, `design-lifecycle-email` and `design-promo-email`. One revises or converts existing material, `edit-email-html`. The skill `prepare-poptin-campaign` builds a Poptin Campaign import package after the user opts in, and `qa-email-html` reviews email HTML without sending anything. The last, `write-email-copy`, handles the wording. In alphabetical order, the full set is `design-email`, `design-lifecycle-email`, `design-promo-email`, `edit-email-html`, `prepare-poptin-campaign`, `qa-email-html` and `write-email-copy`.